`anthropic::types::beta::messages::MessageCreateParams` is the parameter type for beta Messages requests in the Claude API Rust SDK (the `anthropic` crate, in beta). It breaks the pattern of its module: most types there, including `BetaMessageParam` and `BetaFallbacksParam`, start with `Beta`, but this one has no prefix. Only the import path separates it from the type of the same name in `anthropic::types::messages`, which is the wrong one for a beta request.

```rust
use anthropic::types::beta::messages::{BetaMessageParam, MessageCreateParams};

let params = MessageCreateParams::new("claude-opus-5-6", [BetaMessageParam::user("Hi")], 16000);
```